**Enterprise Admin Console limits on the Windows SSH client**

The Enterprise Admin Console can deliver Claude Desktop's SSH client settings, including `sshClientPath`, the key that names the SSH program for remote sessions. Two kinds of value don't connect when they come from the console. One is a client that isn't Microsoft's. The other is a path that starts with `%LOCALAPPDATA%\`. Either one, delivered through the console, leaves the Windows device unable to connect to its SSH host with that setting.